A parts distributor has Claude check stock on five supplier websites. The code compares each requested URL with the five domains before loading it, yet the logs show the browser ending up on a sixth host after a supplier page redirected.

With the browser use tool (`browser_toolset_20260801` on the Claude API), the application runs the browser, so it decides which hosts Claude can reach. A single check on the starting URL misses redirects. The recommended setup enforces a domain allowlist in two places. The first is the network layer. The second is the handler for `navigate`, the member tool that loads a URL, which should re-check the allowlist after redirects.

The distributor should also block loopback, link-local, and private address ranges unless the task needs them. Checking public supplier sites doesn't, so those ranges stay closed here.